After a sports statistics chatbot switched from Claude Fable 5 to Claude Fable 5.1, its cost forecast came out too high. Both models charge $10 per million tokens (MTok) for base input, and the developer's script always prices reused prompt text at one tenth of that.

No single multiplier holds, because the price of prompt cache hits and refreshes differs by model:

- 0.025x base input on Claude Fable 5.2, Claude Mythos 5.2, Claude Fable 5.1 and Claude Mythos 5.1
- 0.05x on Claude Opus 5.6, Claude Opus 5.5, Claude Sonnet 5.6 and Claude Sonnet 5.5
- the standard 0.1x on all other models

A cache hit is a read of a prompt prefix that prompt caching has already stored. On Claude Fable 5 it costs $1/MTok, and on Claude Fable 5.1 it costs $0.25/MTok. The script should look up the multiplier by model.